Logs that record only the error code of a failed refresh can't reveal whether the user cut the link or the token simply went stale. Say an app sends an old refresh token after the user signed in again with offline access: the connection is still active, yet the failure matches the one for an unlinked app. Expiry looks no different. In the Sign in with Claude beta, all three outcomes share the code `invalid_grant`.